# Questions and answers: variable wording in Claude Code plugin messages

**Why does my message say `holds records under` and not `holds a record under`?**

Both refer to `installed_plugins.json`, the file of plugin install records. The singular form, `installed_plugins.json holds a record under "<id>" that this version of Claude Code cannot read`, names one record. The plural appears when several records have the problem.

**What if the message mentions a format version?**

`installed_plugins.json is in a format (version <N>) that this version of Claude Code does not know` is printed instead when the file as a whole declares a format that the running version doesn't know.

**How can a script detect an unreadable record without matching prose?**

Add `--json` to `claude plugin install`, `claude plugin uninstall` or `claude plugin update`:

```shell
claude plugin update formatter@my-marketplace --json
```

The result line carries the same text in `message`, together with `failureCode: "install_records_unreadable"`.

**What does the text in parentheses mean in `does not load (...), so Claude Code ignores the whole file`?**

That warning concerns a settings file, and the parentheses name its error. `its "<key>" is not valid` points to a setting whose value Claude Code doesn't accept. `it is not a JSON object` means that the top level of the file is something other than an object, for example an array.

**Does the warning list every invalid setting?**

No. When more than one value fails, it names the first setting and gives a count of the rest, as in `its "permissions" and 1 other value are not valid`.